Agent, environment, session and events make up the vocabulary of Claude Managed Agents, which is in beta. The agent is the model with its prompt and tooling, the environment says where work runs, the session is a running instance, and events are the messages passed back and forth. They appear in order in the workflow:

1. Create an agent.
2. Create an environment.
3. Start a session.
4. Send events and stream responses.
5. Steer or interrupt when needed.